For driving sub-agents to fulfill user needs, L'Oréal's tests had proven certain models to be by far the most capable and advanced, according to the company's Thomas Menard. He listed them as "Claude 3.7, then 4 and now 4.5 Sonnet." Menard, who is Head of Agentic Platform and LAB at L'Oréal, made the claim in the Claude customer case study about the company's conversational analytics system, which uses Claude as the orchestrator of specialized agents.